# How to find the with-and-without-caching data in Claude Cookbooks

The latency optimization notebook in the anthropics/claude-cookbooks GitHub repository has a Prompt caching section that compares the baseline with and without caching. These steps lead to the data it rests on.

1. **Open the folder.** `latency_optimization/results` contains `sweep.jsonl`, `baseline.jsonl` and `race.jsonl`. Read each file line by line, since a line is one task attempt.

2. **Take the uncached side from baseline.jsonl.** No request behind this file carried `cache_control`. It has 1 setting and 3 rounds, and all 462 attempts that ran also count, because no rule left any out.

3. **Take the cached side from sweep.jsonl.** Every line there ran with prompt caching on. Keep in mind that rules left some attempts out: 67 whose first request found a cold cache and 7 in which a request was tried again.

4. **Separate the two by the `caching` field.** It reads "on" in sweep.jsonl and "off" in baseline.jsonl, and it is the field that the notebook's Prompt caching section uses for the comparison.

5. **Check the setting behind each line.** `Sweep` in `latency_stats.py` reads `caching` together with `round` and the six Config fields, which are `model`, `effort`, `thinking`, `speed`, `loop` and `commentary`. Because sweep.jsonl spans 33 settings while baseline.jsonl has one, these fields tell you which setting a line ran under.